The description of a custom skill tells Claude when to invoke that skill. A custom skill is one that a user creates and uploads to teach Claude a specific workflow. Anthropic's best practice, labeled "Be specific," is to write this description clearly, because a specific description lets Claude know when the skill applies. If Claude isn't using a skill, one check is whether the description field clearly explains when it should be used.